A person who wants to opt out of FullEnrich, or to have it delete their personal data, does not need to be a FullEnrich customer or hold an account. In its Claude marketplace listing, the company says such requests are handled directly by FullEnrich, and that a deletion request leads it to remove the personal data it holds. Requests can be emailed to support@fullenrich.com or submitted at https://fullenrich.com/optout, the page titled Do Not Sell My Information.